The operator of a municipal library's help desk wants Claude to answer questions from a large pile of policy documents, and she needs to learn how to find the right passages for each question. The Retrieval Augmented Generation (RAG) module of the Claude Academy course "Claude with Google Cloud's Vertex AI" teaches this subject. Its lessons run in this order: Introducing Retrieval Augmented Generation, Text chunking strategies, Text embeddings, The full RAG flow, Implementing the RAG flow, BM25 lexical search, A Multi-index RAG pipeline, Reranking results, and Contextual retrieval. The module ends with the Quiz on Retrieval Augmented Generation, which is quiz 5 of 9 and is listed at 6 minutes. Extended thinking is the lesson that follows it.